**A freight quote with the destination missing**

A freight-quoting assistant on `claude-opus-5-6` lets Claude call the company's own pricing function. Now and then a response stops midway through that call, and a developer has written a patch that closes the open braces and runs whatever is left.

That patch should go. The app's requests enable Resumable Messages, a Claude API beta (header `resumption-2026-10-08`) in which a turn can pause before Claude finishes and continue later from a token. A pause can land inside a call to a client tool, meaning a tool that the application executes. Such a call is incomplete, and the application must neither parse it nor run it. The right move is to resume the turn, sending back the complete blocks, and to run calls only once `stop_reason` is `tool_use`.